`Anthropic` 13.0.0 is the C# SDK release that introduces Claude API version `2026-10-21`. Version 1.0.0 of `Anthropic.Bedrock`, `Anthropic.Vertex`, `Anthropic.Foundry`, `Anthropic.Aws`, `Anthropic.GoogleCloud` and `Anthropic.Mcp` needs it, and a project that uses any of these packages moves them to 1.0.0 in the same upgrade. Skipping that step is not caught at install time: an earlier version of such a package still installs next to `Anthropic` 13.0.0, but it can fail when it runs.